An IT helpdesk bot relays ticket lookups through hand-written glue code, and its developer pastes the team's troubleshooting procedures into every prompt. Three Claude API features are on the shortlist for a rewrite: the MCP connector (`/v1/messages` with `mcp_servers`) for the ticketing system's MCP server, Agent Skills (`/v1/skills`, or `/v1/messages` with `skills`) for the procedures, and MCP tunnels (`/v1/tunnels`), which are a research preview.

All three share one data-handling status. None is eligible for HIPAA readiness or for zero data retention (ZDR), in either the Legacy form or the beta Enterprise Frontier Safeguards (EFS) form. Skill data and MCP connector data are retained according to Anthropic's standard policy. An organization with one of these arrangements should not rely on the API to block the features. Under ZDR, any data that they handle falls outside the arrangement and follows each feature's own retention policy.